A localization manager at a language-learning company is preparing a launch in a new market. He needs another language added in Contentful, a separate working area for the project and labels for the launch content, and he asks how much of this setup an AI agent could handle.

Among the tools listed for the Contentful MCP plugin in the Claude marketplace are several for this kind of setup. For environments there are create_environment and delete_environment. For locales there are create_locale and delete_locale, and for tags there is create_tag.

Space admins decide which of these are exposed to AI clients, using the dashboard of the Contentful Remote MCP App. He can therefore ask his admin to turn on create_locale and create_tag and keep delete_environment and delete_locale off.